1080p, 1440p and 2160p are the three target resolutions available when upscaling a MegaScenes library video through a plugin in the Claude marketplace. A user who prefers to think in multiples rather than in resolutions can instead ask for the video to be upscaled 2x or 4x. Both sets of choices belong to the plugin named HD Video Upscaler.